**Assigned a custom role to a group, nothing changed. Why?**

*Claude Enterprise. The members show as User. I figured the group's custom role would layer on top of that.*

It doesn't layer. On Claude Enterprise plans, custom roles take effect only for members whose role is set to "Custom." Anyone with the User, Admin, or Owner role draws permissions directly from that role, and custom roles have no effect on them. Your members are still Users, so they keep User permissions regardless of the custom role on their group. Change their role to "Custom," and the custom roles assigned to their groups will govern their access.